**What is the matter-workspace skill in Anthropic's claude-for-legal repo, and who is it for?**

`matter-workspace` is a skill in the litigation-legal plugin, titled the Litigation Counsel Plugin, in Anthropic's GitHub repository anthropics/claude-for-legal. It manages matter workspaces for practices that serve several clients. A matter workspace holds one client's or engagement's context apart from all the others. With the skill, a user can create a workspace, list the existing matters, switch which matter is active, close one by archiving it, or detach from the active matter and work at practice level only. Its description says to use it when someone wants to do any of those things. The command is invoked as `/litigation-legal:matter-workspace`.